# Worked example: watching one subagent write

A Claude Managed Agents session (beta, header `managed-agents-2026-04-01`) has delegated work to a subagent, and a developer wants that subagent's text printed in a terminal as it is generated. In a multiagent session each session thread has an event stream of its own, so the job is to pick the right thread and read from it. The code uses the Python SDK with an existing `client` and `session`.

```python
child_thread = next(
    thread
    for thread in client.beta.sessions.threads.list(session.id)
    if thread.parent_thread_id is not None
)

with client.beta.sessions.threads.events.stream(
    child_thread.id,
    session_id=session.id,
    event_deltas=["agent.message"],
) as stream:
    for event in stream:
        match event.type:
            case "event_delta":
                print(event.delta.content.text, end="")
            case "agent.message":
                print()
                for block in event.content:
                    if block.type == "text":
                        print(block.text, end="")
                print()
            case "session.thread_status_idle":
                break
```

The filter at the top skips the primary thread, whose `parent_thread_id` is null, and takes the first child.

The stream call takes the thread ID positionally and the session ID as the `session_id` keyword. Its `event_deltas` argument is the same opt-in that the session-level stream uses, with the same accepted values.

Each `event_delta` holds one fragment in `event.delta.content.text`. Those fragments are a best-effort preview. The authoritative text arrives afterward in the buffered `agent.message`, so the loop prints that event's `text` blocks in full.

The exit condition is `session.thread_status_idle`. The platform emits it when the thread's turn completes and the thread goes idle.